**Can I make the history check deterministic on Claude Fable 5.1?**

*Our tests rewrite old messages on purpose, and I want them to fail every time. Sometimes they don't seem guaranteed to. Is there a switch?*

There is. Claude Fable 5.1, like Claude Opus 5.5, doesn't enforce the history-editing check (the rejection of thinking blocks whose preceding conversation changed) for every account. Set `thinking.block_binding.prefix_mismatch_behavior` to `"error"`, under the beta `thinking-binding-controls-2026-08-01`, and the "bound to a different conversation" 400 always comes back. Leave it unset and the 400 is only possible.

On Bedrock and Vertex, that possible 400 applies to accounts and projects that first used Claude there on or after August 31, 2026. Accounts and projects that started earlier might get it or might not.